A solo in-house attorney needs a longer period in one clause of a SaaS contract and a heavier change in another. She wants a rule for how much text to touch each time.

The saas-msa-review skill, in the commercial-legal plugin of Anthropic's claude-for-legal repository, gives Claude an order for redlines. Claude replaces a word before a phrase, as in "twelve (12)" to "twenty-four (24)". It replaces a phrase before a sentence, as in "paid by the Buyer" to "paid and payable by the Buyer". It restructures a subclause, for instance by adding "(a)" and "(b)", before replacing the sentence, and it replaces a sentence before the clause. A whole clause goes only when the counterparty's version is so far off that surgical edits would be harder to read than a fresh draft. The transmittal should then say that the clause was replaced because the changes were extensive.